**Auditing what the evaluated model can see**

Before scoring a Claude agent on an eval that has a rubric, trace every path into the agent's context. Does the system prompt contain the rubric? Could a tool result return it? Can the bash or code-execution tool open a file that holds it, or does the container mount it as a fixture? Any yes is a leak, and reference answers and expected outputs face the same questions. Isolating ground truth means keeping all of this material in the grader only.